**How to export audit logs from a Claude Enterprise organization**

Audit logs record account, project and administrative events in an organization, and Claude offers them to Enterprise organizations only. An Organization Owner or Primary Owner can run the export.

*Standard steps*

1. Open Organization settings > Data and Privacy.
2. Click the "Export logs" button. Claude aggregates all of the organization's audit logs from the past 180 days.
3. Watch the inbox of the Owner who clicked the button. The email with the download link goes to that person, and it may arrive after a delay while the logs are aggregated.
4. Download the file promptly, because the link is active for 24 hours.

These steps do not work for an organization that uses customer-managed encryption keys, since the "Export logs" button can't be used there. Its audit log events are available in the Compliance API.

*Steps for Claude Desktop on a third-party provider (3P)*

An organization that runs Claude Desktop on a third-party provider and manages it from the Enterprise Admin Console won't find a Data and Privacy page. It follows a different path:

1. Open Organization settings.
2. Go to the Telemetry & updates page under Desktop 3P.
3. Click "Export logs" under Compliance.

The file from this 3P path is incomplete in one respect: some administrator changes are left out, such as new API keys and saves of the Claude Desktop configuration and permission policies. Those changes are recorded in the Activity Feed of the Compliance API, beginning when the Primary Owner turns on the Compliance API switch.